**Before I publish a plugin that connects to an MCP server, what should I have covered on the authentication side?**

The plugin-dev toolkit's MCP authentication reference sums up seven best practices for Claude Code plugin developers:

1. Prefer OAuth when the service supports it.
2. Use environment variables for tokens.
3. Document all required variables in the README.
4. Provide setup instructions with examples.
5. Never commit credentials.
6. Use HTTPS/WSS only.
7. Test authentication thoroughly.

In practice, the second item means writing a header as `"Authorization": "Bearer ${API_TOKEN}"`, and the third and fourth mean showing users a line such as `export API_TOKEN="your-token-here"` in the README.